When a user asks "does this need GC sign-off", "route this for approval", "escalate this" or "who needs to approve this", or when another skill turns up an issue that exceeds what the reviewer may approve, the commercial-legal plugin in Anthropic's claude-for-legal repository has a skill for the job. The user supplies either a description of the problem or a pointer to a review memo, as here:

```
/commercial-legal:escalation-flagger
Reference: acme-review-memo.md
Issue: §8.2 indemnity carveouts
```

This command invokes the escalation-flagger skill.